On the Free, Pro, Max, and Ultra plans, Claude users have beta access to a pair of optional time controls. The first gives a gentle prompt once a chosen amount of daily use is reached, and the second adds mild friction during periods the user has reserved for other things. Their names in Claude's settings are Break reminders and Quiet hours.